**Restart, wait, or neither after rotating a proxy secret**

After you store a new token for Claude Code's self-hosted Agent Proxy, the next step depends on where the proxy reads it. A 5-minute wait covers a value in a cloud secret manager. A restart is needed for an `env:` value and for any change to the secrets file itself. No restart is needed when the value comes from a file, but a Kubernetes pod may show the new content more than a minute late. Run `ls -lL /etc/agent-proxy-secrets/example-api-token` in the proxy's container and confirm the time before revoking the previous token. That restart-free case is the `file:` source.